`resources["./agents/<name>.md"].id` is where `claude-lock.json` keeps an agent's ID once the `ant` CLI's `ant apply` has created it in Claude Managed Agents. Entries are keyed by the path that the plan printed. The lockfile has to stay beside the definition files, and in a repository both get committed, because the next `ant apply` creates duplicates when the lockfile is absent. The running app should not read it. The IDs that the app needs are copied once into its own config or environment variables.